`waypoints/research_summary.md` is the output of Research Only mode in the clinical-trial-protocol-skill from Anthropic's anthropics/life-sciences repository. Once Step 1 completes successfully, the skill has Claude read two waypoint files, the files in which it stores analysis data: `waypoints/intervention_metadata.json` for intervention details and `waypoints/01_clinical_research_summary.json` for research findings. Claude then writes a formatted markdown summary from them and saves it at that path.